**Finding the memory stores of a Claude dream**

To identify which memory store a dream read and which one holds its output, look for entries shaped like `{"type": "memory_store", "memory_store_id": "..."}`. A dream is an asynchronous reorganization job in the Claude Dreams API, whose response shapes may still change during research preview. In the sample `BetaDream` response, such entries fill two arrays, `inputs` and `outputs`. The same sample shows the object `{"type": "create_new"}` as the value of `output_behavior`.